The Admin API method for step 3 of offering Enterprise Frontier Safeguards (EFS) on Claude Platform, connecting the company's own bucket, applies two settings to the customer-owned storage steps. The request that registers the bucket includes no user profile ID. If the company uses a customer-managed key, it creates the key and validates it, then halts before the attach step.